# Header, Field or Both: Choosing a Preserved-Thinking Test on the Claude API

Claude models with preserved thinking (Claude Fable 5.1 and Claude Fable 5.2 among them) check replayed `thinking` blocks against the system prompt, tools and messages that preceded them. Two beta controls on the Messages API relate to this check: the header `anthropic-beta: thinking-binding-controls-2026-08-01` and the body field `thinking.block_binding.prefix_mismatch_behavior`.

| What is sent | Result | Use |
|---|---|---|
| Header only | Enforcement is not turned on; failed blocks are listed when the request gets no error | Finding edits in production |
| Header and field | Enforcement applies to that request | Measuring the cost on a test slice |
| Field only | 400 today | None |

**Choose the header alone to locate history edits in live traffic.** The model receives exactly what it would have received without the header, so adding it carries no risk. When such a request completes without an error, which is possible on Claude Fable 5.1 for example, the API records the check and lists every failing block as a `thinking_mismatch_allowed` entry in the response's `input_transformations` array. Those blocks reached the model unchanged.

**Choose both to learn what enforcement costs.** The field is the opt-in, and it works request by request. Header-only traffic cannot answer the cost question, since the header does not enable enforcement. Add this to each test request:

```json
{"thinking": {"type": "adaptive", "block_binding": {"prefix_mismatch_behavior": "drop_block"}}}
```

**Avoid the field alone.** Without the header, the API currently answers with a 400 whose text ends in `block_binding: Extra inputs are not permitted`. A test run that counts this 400 as a detected history edit is wrong, since the error does not show that the check took place.